**Running an MCP prompt without passing anything**

Sometimes you have no values to hand to a prompt that an MCP server exposes in Claude Code. In that case the command alone is enough, written as `/mcp__`, the server name, two underscores, and the prompt name. With a server configured as `github` that offers a prompt named `list_prs`, you would enter this at the Claude Code prompt:

```text
/mcp__github__list_prs
```